A property manager's automation located the rent-amount box on a listing site, moved on to another page, came back, and tried to use the same handle for the box. Her contractor wants to understand how long such a handle stays good.

The handle is an element reference. In the Claude API's beta browser toolset it is expressed as a `BetaBrowserRefTarget`, which has `type: "ref"` and a `ref` string returned by a prior `read_page` or `find` result:

```json
{ "type": "ref", "ref": "ref_7" }
```

Two limits govern these references. They are scoped to the tab that produced them, so a reference belongs to that one tab. They also become stale after navigation or a major re-render of the page. Since the automation navigated away, its old reference is stale, and a new `read_page` or `find` result is where a current one comes from.